**A user says connecting to our Google server in Claude Desktop fails. Where do I see the actual error?**

Look in `main.log`, which is in Claude Desktop's logs directory on that user's device. On third-party inference deployments, sign-in error messages for Google's remote MCP servers, such as BigQuery or Gmail, are written there. Two messages to search for are `client_secret is missing` and `invalid_client`. The first shows up after the browser sign-in succeeds and means the server's entry lacks a **Client secret**. The second means the secret doesn't match the OAuth client named in **Client ID**, or it was deleted in Google Cloud. Ask the affected user for the file from their own machine.